**Is ETL Integrator one of Anthropic's own plugins? I noticed it has an "Anthropic verified" label in the marketplace, so I assumed Anthropic built it.**

No, Anthropic did not build it. ETL Integrator is made by Fibtec Limited, which the Claude plugin marketplace names as its maker. The "Anthropic verified" label does appear on its listing, so you read that part correctly, but authorship belongs to Fibtec Limited. The plugin is meant to be used from Claude Code, where it generates ETL scripts, REST and GraphQL connectors and webhook handlers.